Omar manages sales enablement and plans to feed recorded customer calls into a voice guide. He is curious whether a customer's name, spoken in a call that makes a good example, would appear in the finished document.

The guideline-generation skill in Tribe AI's Brand Voice plugin gives Claude three privacy constraints and says to enforce them throughout the entire generation workflow, not only at output time:

- Redact customer names and contact information from all examples.
- Anonymize company names in transcript excerpts if requested.
- Flag any sensitive information detected during processing.

The conditions differ. Redacting customer names and contact details applies to every example, while anonymizing company names in transcript excerpts happens on request. If Omar wants the company names in excerpts hidden too, he has to ask for it.